**Am I right that the ownership check on connected drives in the Small Business plugin only matters for grant writing?**

That is too narrow. The tenant-scope rules in Anthropic's Small Business plugin, which treat a connected document store as not the owner's by default, govern `grant-rfp-writer` first, for past submissions taken from Drive or M365. The same four rules are also linked at the first read in eight other skills: `proposal-builder`, `contract-review`, `job-post-builder`, `hiring-screener`, `inbox-manager`, `speed-to-lead`, `outreach-composer` and `invoice-chase`. The rules are kept in one file, `small-business/shared/tenant-scope.md`, which is shared across the plugin.